After a company restates its revenue, a wealth management analyst updates one cell in a peer spreadsheet, and the margin beside it does not move. Someone had typed the percentage in by hand, and nothing on the sheet showed it. Two items on the output checklist of the comps-analysis skill, in Anthropic's financial-services repository, address this. The skill teaches Claude to build comparable company analyses in Excel or spreadsheet format.

First, formulas must reference cells rather than hardcoded values. A margin is written as a ratio of cells, as in the skill's formula reference:

```excel
=B7/C7                   // Simple ratio (Margin)
```

Second, visual formatting must follow the convention of blue for inputs and black for formulas. On a sheet built this way, the margin would recalculate from the revised revenue cell, and color would show the analyst which cells are typed inputs and which are calculated.